**Official GitHub MCP server**

The official GitHub MCP server is a Model Context Protocol (MCP) server that opens GitHub's ecosystem to an agent. Connected to an agent built with the Claude Agent SDK, it provides over 100 tools. Their range runs from managing issues and pull requests to monitoring CI/CD workflows and analyzing code security alerts. The server works with public repositories and with private ones. In the Claude Cookbook example it runs in Docker and needs a GitHub Personal Access Token.